`neuromorpho-database` and `openneuro-database` are the neuroscience skills in Claude Science, the agentic research app from Anthropic. A skill here is pre-built Python code that, if enabled, gives access to an open scientific database. `neuromorpho-database` retrieves neuron morphology reconstructions and morphometrics from NeuroMorpho.Org, selected by species, brain region, or cell type. `openneuro-database` finds and pulls BIDS-formatted MRI, fMRI, EEG, MEG, or PET datasets from OpenNeuro.